One overloaded agent powers a used-sailboat buying guide. It searches five listing sites one after another, carries tools for engines, rigging and paperwork, and occasionally faces a difficult valuation.

Multiagent orchestration in Claude Managed Agents (beta, header `managed-agents-2026-04-01`) lets that agent coordinate others. It best suits complex tasks that span a variety of surfaces or consist of several well-scoped tasks serving one goal, and this job qualifies. Three patterns work well:

- **Parallelization:** independent subtasks run simultaneously. The five searches fan out, and the lead agent synthesizes the results.
- **Specialization:** work is routed to agents with domain-focused system prompts and tools. An engine agent and a rigging agent replace one agent loaded with every capability.
- **Escalation:** a more capable agent or model takes a subset of complex subtasks, such as the valuation. Consulting a model means giving the session an advisor, which Amazon Bedrock does not offer.